The `viewMode` setting, which picks Claude Code's starting transcript view, is accepted in any settings file: user, project, local or managed. Once set, it overrides both the sticky `/focus` selection and the `verbose` setting (the key that turns on full tool output). It is unset by default, and then `verbose` and your last `/focus` choice apply. The `--verbose` flag takes precedence over both the `viewMode` and `verbose` keys for one session.

```json
{
  "viewMode": "verbose"
}
```